**Q: Curious what a "self" subagent really is in Claude Managed Agents. Is it a stripped-down helper that I have to configure separately, or what does it inherit?**

There is nothing separate to configure. When the roster (the agents a coordinator can delegate to) contains `{"type": "self"}`, each subagent is a copy of the coordinator with the same model, the same system prompt and the same tools. One thing is removed: a copy cannot delegate further.

The coordinator hands each copy a self-contained sub-task and combines what the copies report. Asked to compare four libraries, for instance, it can give one library to each copy and merge the four reports. Each copy runs in its own thread with a fresh context window, and only its report returns to the coordinator. Multiagent sessions are part of the Managed Agents beta.